Six golf clubs use a tee-time assistant built on Claude through Amazon Bedrock, and the vendor saved the same bucket and key on all six projects. Writing the on-call runbook, an engineer asks what neglect could cut a club off.

The clubs are end customers under Enterprise Frontier Safeguards (EFS), which keeps retained prompts and responses in customer-controlled storage. Two failures put access to the models that EFS covers at risk:

1. **Ignored Safety Cases.** These are files of transcripts flagged for possible misuse. If a club's Cases go unanswered and Anthropic can't reach the vendor, that club might lose access. The vendor asks its Anthropic account team to get it back.
2. **Unavailable storage.** A key or bucket that becomes unavailable should be restored within 24 hours. Past that, every end customer using it, all six here, can lose access.